**We brought our own server certificate to a Claude Enterprise MCP tunnel install that had the wrong ID. The right tunnel has no entry for our certificate authority. Now what?**

Ask an Owner (Owner or Primary Owner) to add the certificate authority (CA) on the correct tunnel's page, reached from **Organization settings > Tunnels** in claude.ai. Adding it lets the correct tunnel trust your CA. Once that's done, go on to deploying the correct value. The same path applies if you supplied the CA itself.

Make sure the CA is truly absent first. If the Owner finds it listed as revoked, it must not be added; you replace the revoked CA instead. An install whose CA was created by the setup component follows different steps, which involve a setup token.